Before starting prompt tuning on a car-rental FAQ assistant that uses the Claude API, a developer divides his eval into tuning cases and held-back cases. He has two worries: that the halves differ in difficulty, and that a random division leaves too few hard cases to learn from.

The first worry has a direct test. At baseline, compare the train mean with the test mean. They should agree within noise. If they don't, re-draw the split before round 1 of the hillclimb, the repeated cycle of changing the prompt and re-scoring. The draw is random, stratified by `tags[0]` (each case's first tag), and never based on baseline score.

The second worry needs no special split. With a randomly drawn train set, the analyzer that produces fixes can still focus on the failures found within train.